# Interview questions on Claude usage reporting, with model answers

*Which endpoints does a legacy integration call, and what must change first?*

The legacy Usage and Cost API is `/v1/organizations/usage_report/messages` plus `/v1/organizations/cost_report`, and it takes no beta header. Its migration target, the Usage and Cost Analytics API, is in beta and needs `anthropic-beta: analytics-usage-cost-2026-08-24` on every request. The two legacy endpoints aren't available to Claude Enterprise organizations.

*A Claude Enterprise integration migrates and its token totals rise. Is that a bug?*

It may not be. `/v1/organizations/usage_report/messages` omits usage from some Claude products, for example Cowork, text chats in Claude and Claude Code in the terminal. The Analytics API counts that usage.

*How is the Analytics API called on Claude Platform on AWS?*

Both the usage and cost endpoints use the Claude Platform on AWS base URL and its authentication, with no Admin API key. AWS IAM authorizes the calls through the `ListAccountUsage` and `ListAccountCost` actions. A strong answer adds that a request covers only the workspaces in the called endpoint's AWS region, so full coverage means calling every region's endpoint.

*Which dimensions are empty there?*

Seven are `null` on every row: `user_profile_id`, `claude_tag_category`, `claude_tag_user_id`, and the Claude Managed Agents dimensions `agent_id`, `environment_id`, `deployment_id` and `session_id`.

*What is the equivalent on Claude Models on Google Cloud (Anthropic managed)?*

Requests go to the organization-level base URL with Google Cloud credentials in place of an Admin API key. The `/usage` endpoint requires the `usageAnalytics.list` IAM permission, and `/cost` requires `costAnalytics.list`.